`RTMSManager.on(event, callback)` is the handler form for consuming Zoom RTMS media in the Zoom plugin for Claude. Callbacks for `audio`, `video` and `sharescreen` receive `{ buffer, userName, timestamp }`, while the `transcript` callback receives `{ text, userName, timestamp }`. The audio buffer holds PCM 16-bit samples. The video buffer holds H.264 NAL units, which can be decoded with FFmpeg, saved or streamed. The screen share buffer holds a JPG/PNG image or an H.264 frame.

```javascript
RTMSManager.on('video', ({ buffer, userName, timestamp }) => {
  videoDecoder.decode(buffer);
});
```